**Holding an agent run until a person picks an option**

An agent run on a server must stay paused while someone in a browser decides how to answer Claude's question. A pending promise does the job in the AskUserQuestion HTML previews demo. Its resolver goes into a `Map` as the question is sent over WebSocket, and the incoming reply triggers the resolver. The result handed back to the Claude Agent SDK (TypeScript) has this shape, with the user's choice under `updatedInput.answers`:

```ts
{ behavior: "allow", updatedInput: { questions, answers } }
```

The run resumes from there. All of the waiting takes place inside the `canUseTool` callback that intercepted `AskUserQuestion`.